A "sponsor" Interest Group was an idea that SEP-1302 (created 2025-08-05) considered and rejected for Model Context Protocol (MCP) governance. Under it, every Working Group, which produces deliverables, would have been required to be owned or spawned by an Interest Group, which hosts discussion of problems, so that the community could see a clearer progression of ideas. The SEP dropped the requirement to avoid adding a new layer of governance and to stay aligned with how the less formal groups already operated.